Pasting the same playbook, form NDA, and fallback clauses into each new conversation is unnecessary in Claude. Put that material, along with standing instructions, in a project, and start the relevant chats there so each of them draws on it. Legal teams can scope this container by agreement type (NDAs, for instance), by one matter, or by a policy area like privacy.